MuData is the recommended input format for the MultiVI workflow in the scvi-tools skill of Anthropic's bio-research plugin. MultiVI is a model for multiome data, meaning RNA-seq and ATAC-seq from the same cells. The workflow imports `scvi`, `scanpy` as `sc`, `mudata` as `md` and `numpy` as `np`. A MuData file is loaded with `md.read`; `mdata.mod['rna']` is then an AnnData of RNA counts, and `mdata.mod['atac']` is an AnnData of ATAC counts.

```python
import scvi
import scanpy as sc
import mudata as md
import numpy as np

mdata = md.read("multiome.h5mu")
```